`requires-python`, `python_requires`, `python-version`, `py39` and `3.9` are the strings that reveal a leftover Python 3.9 floor in a project moving the `anthropic` Python SDK from 0.x to 1.x. A floor is the lowest Python version that a project declares or tests. These strings turn up in dependency manifests, CI config, `tox.ini`, `noxfile.py`, `.python-version` and `Dockerfile`. Each hit deserves a look because `anthropic` 1.x requires Python 3.10 or later.

```bash
rg -n -F -e requires-python -e python_requires -e python-version -e py39 -e 3.9 \
  pyproject.toml tox.ini noxfile.py .python-version Dockerfile
```